Best practices for building AI agents and for prompt engineering on coding work are among the topics of one on-demand webinar on claude.com. The same session explains how to get the most from Claude Opus 4 and how Cursor, whose product is an AI code editor, optimizes the performance of Claude. All four topics belong to the webinar titled "How Cursor is pioneering new coding frontiers with Claude Opus 4."